Henrike is writing a strategy guide for a friend's RPG Maker MV game and needs to understand the geography first. The project has towns, caves, house interiors and a castle, and clicking through them one at a time does not tell her which place leads to which. She wants the entire layout in a single picture.

The Living World Kit Lite for RPG Maker plugin by oasis-b includes a command that produces one:

```
/world-map
```

According to the plugin's listing, `/world-map` draws every map of the RPG Maker game and how the maps connect, as a diagram. Two things appear in the result: all of the maps, and the links between them. When Henrike needs detail on a single location, the plugin's `/explain-map` command walks through one map with its events, exits and what happens where.